A product marketer for a kitchen-equipment company already keeps his brand voice, customer audiences and product specifications in Jasper. He has started drafting launch copy in Claude and needs versions in several languages, but he does not want to retype all that background each time.

The Jasper plugin in the Claude Marketplace is meant for this. According to its listing, the plugin brings a user's Jasper brand voices, audiences, style guides, knowledge as context and product details into Claude. The listing also says it includes agents for GEO and for multi-language translation. Several of the plugin's tool names match these items: get-jasper-brand-voices, get-jasper-audiences, get-jasper-style-guides and search-knowledge-base, along with get-jasper-agents and run-jasper-agent. He can add the plugin through the "Add to Claude" link on the listing.